**Q: Firewall team wants exact egress rules for an MCP tunnel. Is 443 enough?**

Port 443 alone won't do it. MCP tunnels on Claude Platform (research preview on the Claude API) need these outbound paths:

| From | To | Port | When |
| --- | --- | --- | --- |
| Setup component | `api.anthropic.com` | 443 TCP | Provisioning, token rotation |
| cloudflared (Cloudflare's connector) | Tunnel edge: `198.41.192.0/19`, `2606:4700:a0::/44` | 7844, TCP and UDP | Runtime |
| Proxy (Anthropic's router) | Your upstream MCP servers | As configured | Runtime |

Port 443 serves the setup component only. Live tunnel connections from cloudflared go to the edge on 7844, which is listed for both TCP and UDP.